Adding an issue to a project or paging through a project's issues goes through the project's path in Canopy, a JIRA-like app: POST or GET at `/projects/:id/issues`. Fetching, editing or removing one existing issue skips the project and uses GET, PUT or DELETE at `/issues/:id`.

```typescript
listIssues: { method: 'GET', path: '/projects/:id/issues', query: PaginationSchema, response: z.array(IssueSchema) },
getIssue: { method: 'GET', path: '/issues/:id', response: IssueSchema },
```

The entries are named `createIssue`, `listIssues`, `getIssue`, `updateIssue` and `deleteIssue` in the endpoint map of the Canopy build plan, kept in the archived anthropics/riv2025-long-horizon-coding-agent-demo repository.